**Two Claude Tag rule events that look identical**

*There's a `ccr_agent_proxy_rule_updated` in our feed whose details match the previous event for that `rule_id` exactly. Glitch?*

One ordinary cause is an edit to the wording of a path pattern. Claude Tag rule events in the Activity Feed never hold that text. They give only `path_pattern_count`, the number of path patterns on the domain entry. If someone rewrites one of three patterns, the count is 3 before and after, and comparing the events shows no difference. Adding a fourth pattern would move the count. Read the domain entry for the current text.

Events can also look alike when your organization uses a customer-managed encryption key or couldn't be checked for one, because details are left out. The Claude Tag API is a beta limited to Claude Enterprise organizations.